**Internal use, set in two different ways**

**Internal use** is the organization setting that qualifies an eligible organization for the data retention exemption from the Enterprise Frontier Safeguards (EFS, beta) application. The exemption lets an organization that already has Legacy zero data retention use supported Covered Models, the models that require data retention, under that arrangement. On Claude Platform, the company selects the setting itself in the Verification Portal's setup prompts. On Claude Platform on AWS and Claude Models on Google Cloud (Anthropic managed), the portal has no such question, so the Anthropic account team or support sets it on request.